**Context window overflow ends a Managed Agents session**

Context window overflow is fatal to a session in self-hosted Claude Managed Agents: a model request that exceeds the window ends the session. Version 0.20.0 let each model request carry up to 256 KiB more of the input schemas of MCP (Model Context Protocol) tools, which takes up room in the request and can raise its cost. To reduce both risks, enable only the MCP tools that a given agent needs.